**Q: What does "Claude Desktop home" on the Claude for Government Config page do? Any version requirement?**

It sets three things in Claude Desktop together: Chat, Advanced file analysis, and Cowork. Claude for Government release 2026.09.16.1 added the **Claude Desktop home** setting to the Config page, and it needs Claude Desktop 1.52386.0 or later.

Release 2026.10.21.1 later added a **Chat only** choice, which gives members Chat without Advanced file analysis or Cowork; with it, the new home screen shows on Claude Desktop 2.2553.0 or later. That release also made a breaking change: where a setting enforced at a higher level conflicts with the choice, members on Claude Desktop 1.52386.0 or later may lose Chat, Advanced file analysis or Cowork after a required relaunch.